"Content" and "managed settings document only" are two of the marks on Claude for M365 OpenTelemetry span attributes. "Content" means that the attribute carries user-generated data, as `user.message` and `document.url` do. "Managed settings document only" means that the attribute goes solely to a collector delivered by an administrator-managed settings document, such as the one Claude for Government delivers, and only when the administrator selected the attribute's category.